**How `/matter-update` writes its records, step by step**

In Anthropic's litigation-legal plugin, the `/matter-update` skill records a development on a legal matter in two files: the matter's `history.md` and the portfolio's `_log.yaml`. A slug is the identifier for a matter. Once the event details are collected, the skill directs Claude through these steps.

1. **Offer to link a document.** If the update mentions an order, a filing or correspondence, Claude is to ask whether there is a path to link. This step, called the seed doc prompt, is optional, and the skill adds, "Not pushy."

2. **Draft the history entry.** The target is `~/.claude/plugins/config/claude-for-legal/litigation-legal/matters/[slug]/history.md`. The newest entry goes at the top, directly under the `---` that follows the header, in this template:

```markdown
## [YYYY-MM-DD] — [Event type]: [short title]

[Paragraph summary.]

**Fields changed:**
- [field]: [old → new]
- [field]: [old → new]

**Related doc:** [path, if provided]
```

   The "Fields changed" block is left out when no field changed.

3. **Prepare the log update.** In `~/.claude/plugins/config/claude-for-legal/litigation-legal/matters/_log.yaml`, Claude applies any field changes and sets `last_updated` to today, or to the event date if the user overrode the date. The skill notes that the log tracks when the record was last touched.

4. **Confirm before writing.** The user sees both the history entry and the YAML diff, with the question, "Here's what I'll append and update. Good to commit?" The skill rules out silent changes to the log, so each field change appears in front of the user before the write happens.